The On-Call Kit's deploy-rollout triage reference treats a vanished manual fix as a recurring cause that deserves its own check. When a hand-applied config change disappears within hours, and deployment automation manages that config from a template, the usual explanation is that the automation re-applied its template over the manual change. Template apply events around the time of the disappearance are the place to look. The reference concludes that the durable fix must land in the template, while the manual path buys time only until the next apply.